**I remember that things which aren't set up get dropped from the Claude Tag API's lists. Is that only channels? And do I handle every omission the same way?**

It applies to two kinds of objects, and the follow-up differs. In the beta Claude Tag API, which only Claude Enterprise organizations can use, the channel lists hold only Slack channels that are set up. An unlisted channel stores no settings, so its workspace tells you how it is configured. The lists also leave out Slack Enterprise Grid workspaces that aren't set up. For those, open claude.ai and check them there. A script that calls List Slack Workspaces and then List Slack Channels for each result misses both groups, even when it reads every page.